**Q: I only have time to skim. Where in a Clinical Trial Forecast report do I find the part that matters for the decision?**

At the top of each part. The report style guide of the clinical-trial-forecast skill, in Anthropic's anthropics/life-sciences repository, has every section and subsection lead with the finding that most changes the decision. The evidence comes next and the caveats last. A paragraph that could go without losing a decision-relevant fact is cut.

The bottom line also comes first and is written to stand alone, with about 20% more detail than a bare bullet. It gives the recommendation or risk, the key numbers and conditions behind it, and the confidence. Key-findings bullets are full sentences, not stacks of numbers.